A maintainer of a small Python library is tired of automated review comments that flag problems which turn out not to exist. She wants each reported bug backed by evidence before she spends time on it.

The pull request review crew, in `pr-review-crew/` of the anthropics/claude-quickstarts GitHub repository, is built around that kind of proof. It is a group of Claude agents that reviews each pull request that's ready for review, and each agent has one job. A bug hunting agent finds bugs. A verifier proves each one with a failing test, and the crew's own code runs that test. A skeptic scores whether the bug is worth fixing. A patcher writes the fix, and a reviewer then tries to break it.

For the maintainer, the verifier step matters most, because a bug counts as proven through a failing test that the crew's code ran.